**Restricting screen sharing to the host, then reopening it**

To stop participants from sharing their screens so that only the host can, an app built on the Zoom Video SDK for Web makes one call with the argument `true`. To open sharing to anyone again, it makes the same call with `false`. Only the host can do either. The method is `lockShare` on the media stream (`stream`), as documented by the Zoom plugin in the anthropics/knowledge-work-plugins repository.

```javascript
// Restrict to the host
await stream.lockShare(true);

// Open to anyone
await stream.lockShare(false);
```